**Risk Review: Destructive Tools in Our Go, C#, and Python Agents**

**Scope.** Three Claude agents use the SDK tool runner (beta), which executes tool functions automatically. Each has a tool that deletes storage buckets, and each should ask an operator first.

**Finding 1: the loop-level denial is unsafe in all three.** The current code attempts a take-over. That pattern reads the tool call in the yielded message, then sends the assistant message and a `tool_result` for every call by hand. It stops execution in some SDKs, but not these. In Python and C# the function still runs afterward, and Go has no take-over at all.

**Finding 2: the immediate fix is a gate in the function.** Checking approval inside the tool's run function works in every SDK. In C# the check goes in `Run`, and in Go it goes in the tool's handler. A Python version, where `operator_approves` and `remove_bucket` are our own functions:

```python
@beta_tool
def delete_bucket(name: str) -> str:
    """Delete a storage bucket."""
    if not operator_approves(name):
        return "user declined"
    remove_bucket(name)
    return "deleted"
```

**Finding 3: the loops are unbounded.** Set `max_iterations` to cap the whole run. It is separate from per-turn retries, such as re-running a truncated turn with a larger `max_tokens`, which the runner also allows. Any agent that uses a take-over must limit its turns too.

**Recommendation.** Ship the gates now and schedule a move to the manual agentic loop. That is the recommended design for human-in-the-loop approval, as it is for custom logging and conditional execution. The move would also be required if deletion became an async tool (answered at once with `status: "running"`), which the runner does not support.